**A brand-new plugin has nothing to decrypt, so why was my upload refused?**

*Our customer-managed encryption key is unavailable today. I figured existing plugins would be stuck, but I'm creating one from scratch with the Plugins API. Claude Enterprise org.*

New uploads need the key as much as existing content does. In an organization that uses a customer-managed encryption key, a version's files and five of its fields are encrypted with that key. While it is unavailable, both upload routes return `400` with `cmek_key_disabled` or `cmek_key_network_blocked`:

```
POST /v1/organizations/plugins
POST /v1/organizations/plugins/{plugin_id}/versions
```

The first creates a plugin, and the second adds a version to an existing plugin. Either request can also return `503` during the outage. Restore the key, then send the upload again.